**Q: My read is that the legal-clinic plugin's safeguards are fixed and a professor isn't meant to switch them off. True?**

True. The `cold-start-interview` skill in the legal-clinic plugin (anthropics/claude-for-legal) writes a block headed "Output safeguards (applied by every skill)" into the plugin config, and that block ends: "These are not optional and not configurable. They're the baseline." It lists four elements that every output includes. The first is an AI-assisted label. The second is confidence indicators, where the skill says explicitly when it is uncertain. Third come verification prompts, which name specific things the student should fact-check before relying on the output. The fourth is ethical reminders calibrated to the task.